`toolset_name` is a field on the `tool_use` block that Claude emits when calling a member of a client toolset in the Claude Messages API. Its value is `computer` or `browser`. In the same block, `name` holds the member name, and `input` holds that member's parameters with no `action` field. Route calls on `toolset_name` and `name` together: a custom tool might reuse a member's name, and the two toolsets overlap on names such as `screenshot`.